`ActionResult` is the type that an action handler resolves to in the TypeScript email-agent demo from anthropics/claude-agent-sdk-demos, where actions are operations a user runs with one click in chat. When the example `forward_bugs_to_engineering` succeeds, its result has `success: true`, a `message` that states the bug's priority, and a `data` object with three fields: `priority`, `affectedFeature` and `originalSender`, the last taken from `email.from_address`.

```typescript
return {
  success: true,
  message: `Bug report forwarded to engineering team with ${priority} priority`,
  data: {
    priority,
    affectedFeature,
    originalSender: email.from_address
  }
};
```